# Troubleshooting checklist: Claude Cookbook MongoDB RAG notebook

This checklist is for anyone adapting the Python notebook "How to build a RAG system using Claude and MongoDB", published in the Claude Cookbook on March 6, 2024. The notebook runs in Google Colab, stores article embeddings in MongoDB Atlas, and sends retrieved articles to Claude.

**Records that were in my collection have disappeared.** The notebook calls `collection.delete_many({})` ahead of ingestion so that it works with a fresh collection. That call wipes all existing records; the tutorial's own run reported 228012 deletions. Check which collection the variable points to before running the cell.

**I cleared the collection and need to refill it.** Ingestion takes dictionaries rather than the pandas DataFrame `combined_df`, so convert first and then insert in a batch:

```python
combined_df_json = combined_df.to_dict(orient="records")
collection.insert_many(combined_df_json)
```

**I renamed the index or the embedding field.** Update the `$vectorSearch` stage to agree:

```python
{"$vectorSearch": {"index": "vector_index", "queryVector": query_embedding,
                   "path": "embedding", "numCandidates": 150, "limit": 5}}
```

The value of `index` should be the name given to the vector search index at creation, `path` is the field in each document that holds embeddings, and `queryVector` carries the embedded user query.

**I switched embedding models.** Compare dimensions. The query embedding has to match the dimensions in the Atlas index definition, which the tutorial sets to `"numDimensions": 1536` while embedding with VoyageAI's `voyage-large-2`.

**I have no Claude client yet.** Get a Claude API key from the settings page on the official Anthropic website. The notebook reads it from Colab secrets through `userdata`:

```python
import anthropic
from google.colab import userdata

client = anthropic.Client(api_key=userdata.get("ANTHROPIC_API_KEY"))
```